**Q: Double-click in the Claude Messages API browser toolset accepts x/y coordinates, so I figure file uploads can point at the upload field by coordinates too. True?**

That doesn't carry over. The `file_upload` tool sets the value of a file-input element to one or more files, and its input type, `BrowserFileUploadInput`, requires the `target` to be an element reference. That means a `BrowserRefTarget`, whose `ref` comes from a prior `read_page` or `find` result:

```json
{ "type": "ref", "ref": "ref_7" }
```

The input must also include at least one of two arrays, `paths` or `document_ids`, to identify the files. The remaining field, `tab_id`, is optional, and the tool acts on the active tab when it is omitted.